After his company moved Claude Code to an Amazon Bedrock ARN, Callum, a data engineer, found he could no longer adjust how hard the model works on a task, though the model behind the ARN supports it.

Claude Code enables features like effort levels and extended thinking by matching the model ID against known patterns. Provider-specific IDs such as Bedrock ARNs or custom deployment names often don't match, which leaves supported features disabled. The `_SUPPORTED_CAPABILITIES` companion variable tells Claude Code what the pinned model supports on third-party providers:

```bash
export ANTHROPIC_DEFAULT_OPUS_MODEL_SUPPORTED_CAPABILITIES='effort,thinking'
```

The list has to be complete. Once the variable is set, Claude Code enables the listed capabilities and disables unlisted ones for that pinned model, so this example turns on effort levels and extended thinking but leaves off `interleaved_thinking`. When the variable is unset, Claude Code falls back to built-in detection based on the model ID.